**`command_name` in Claude Code telemetry**

`command_name` appears on Claude Code's `claude_code.user_prompt` OpenTelemetry event when the prompt invokes a command. Built-in and bundled command names, such as `compact` or `debug`, are emitted as-is. An alias such as `reset` is emitted as it was typed rather than as the canonical name. Names of custom, plugin, and MCP commands collapse to `custom` or `mcp` unless `OTEL_LOG_TOOL_DETAILS=1` is set.

```bash
export OTEL_LOG_TOOL_DETAILS=1
```